**`TOOLS.md` in Binder Gauntlet**

`TOOLS.md` is a one-page file that users of Binder Gauntlet, Anthropic's de novo miniprotein binder skill, write from the template `TOOLS.md.example`. It should say where the GPU work runs, how to call each tool, where the weights are and how much GPU memory each tool needs. The guide states that in this workflow Claude reads the file first and writes every tool call from it. The template is copied into the working folder like this:

```bash
cp ~/life-sciences/binder-gauntlet/TOOLS.md.example TOOLS.md
```